Only two exceptions let a person's mod touch a settings file in Claude Code: an allowed command that is under way, and the user file when `allowModsToWriteUserSettings` applies. Otherwise the person's, project's and local settings files, plus `keybindings.json` (treated like the user file), are off limits. Writing them with `$.fs.write`, Write or Edit is barred, as is naming them in a process, command or script call. Removing, moving or replacing them, their containing folders, or any link while a settings file is reached through a link is barred too. The sec-default mod enforces this.